The account, bucket name and region of an AWS-backed External Storage appear together in one place in the example response from the Claude API's beta Update External Storage endpoint. There, `account_id` is `"111122223333"`, `bucket_name` is `"acme-safety-retention"`, `region` is `"us-east-1"`, and `type` is `"aws"`. The field of the `BetaExternalStorage` object that holds these four values is `provider_config`.